Before writing any automation, Yuki wants to try the grant once from her terminal. She is the sole engineer at a small architecture firm and needs a service account to administer one workspace.

A curl request to the Claude API's Add Workspace To Service Account endpoint does it:

```bash
curl https://api.anthropic.com/v1/organizations/service_accounts/$SERVICE_ACCOUNT_ID/workspaces \
    -H 'Content-Type: application/json' \
    -H 'anthropic-version: 2026-10-21' \
    -H "Authorization: Bearer $ANTHROPIC_API_KEY" \
    -d '{
          "workspace_id": "workspace_id",
          "workspace_role": "workspace_admin"
        }'
```

She sets `SERVICE_ACCOUNT_ID` and swaps the placeholder `workspace_id` value for her workspace's tagged ID. The variable name `ANTHROPIC_API_KEY` can mislead: the bearer value must be an OAuth access token with the `org:admin` scope, from `ant auth login --scope org:admin` or a workload identity federation rule. An Admin API key is not accepted. A 200 response returns the membership as a `ServiceAccountWorkspaceMember` object.